Anthropic Sandbox Runtime (srt) handles absent `denyWrite` paths differently on a Windows drive under WSL 2 (`/mnt/c`, a 9p mount). There the Windows ACL decides what can be created, and Linux is told nothing of it. The library therefore creates the mount point itself while wrapping the command instead of leaving it to bubblewrap. It stays on the drive, even for a command never run, until `cleanupAfterCommand()` or `reset()`. A file deny in a folder that takes subfolders but no files (`C:\`) is covered by an empty directory.